**I've got the ID of one federation issuer in our org. I assumed changing it would be a PATCH or PUT. What can I actually do with it from Anthropic's TypeScript library?**

Updates go out as a POST. The Anthropic TypeScript SDK has three beta methods for a single issuer on `client.beta.organization.federation.issuers`, and each takes `federationIssuerID` first and a params object second:

- `retrieve` sends GET /v1/organizations/federation_issuers/{federation_issuer_id}.
- `update` sends POST to that same path.
- `archive` sends POST /v1/organizations/federation_issuers/{federation_issuer_id}/archive.

All three return a `BetaFederationIssuer`, so even the archive call hands you the issuer type.

```ts
const issuers = client.beta.organization.federation.issuers;

const current = await issuers.retrieve(federationIssuerID, { ...params });
const changed = await issuers.update(federationIssuerID, { ...params });
const archived = await issuers.archive(federationIssuerID, { ...params });
```